First-pass effort is the variable in three retry policies that Anthropic calculated for Claude Opus 5.5 on its SWE-bench Pro coding subset. Each policy re-runs the failed tasks at `high` effort, and the figures come task by task from the Opus 5.5 runs.

| First pass | Solved | Cost |
| --- | --- | --- |
| `low` | 96.4% to 97.5% | about $0.17 USD |
| `medium` | 96.0% to 97.1% | about $0.24 USD |
| `high` | 96.9% | $0.31 USD |

The ranges cover different run pairings. Cost climbs with the starting effort, while the solve rates overlap and show no clear gain.